**We have accounts on AWS and Microsoft Foundry, and the team lead wants Claude Mythos 5.2 to keep its reasoning after old turns are summarized. Which account do I deploy to?**

AWS is out for this. The feature is compaction and preserved thinking, currently in beta, and neither Amazon Bedrock nor Claude Platform on AWS lists Claude Mythos 5.2 or Claude Mythos 5.1 for it.

Foundry depends on how yours is hosted. Microsoft Foundry (hosted on Anthropic) lists both Mythos models, whereas Microsoft Foundry (hosted on Azure) lists neither. Your remaining options are the Claude API and Claude Models on Google Cloud (Google managed). On all three qualifying platforms you call the Messages API, and the feature requires the `compact-2026-09-04` beta header.